**Building the URL for a Claude for Government audit event collector**

To point a collector at Claude for Government audit events, start with the domain name shown in the organization admin portal's address, or ask an Anthropic representative if it is unclear. Append `/gateway-api/v1/compliance/activities`, a path that does not vary, and send the request as a GET with the key as the value of the `x-api-key` header. This reaches the Compliance API, as in the following request for up to 500 events from a start time:

```http
GET https://<claude-for-government-host>/gateway-api/v1/compliance/activities?since=<start-time>&limit=500
x-api-key: <your-compliance-api-key>
```